The Action Items Draft closes the fictional Miller sample of `/pre-meeting` output in Anthropic's Claude for Financial Advisors plugin. It is a checklist with every box left unchecked, and its entries come from the planning topics and open items raised earlier in the prep document:

```markdown
- [ ] Rebalance decision — confirm in meeting
- [ ] Model partial Roth conversion; send summary
- [ ] Deliver 529 comparison
- [ ] Close umbrella policy review with quote decision
```

The first entry leaves the rebalance decision to be confirmed in the meeting.